During a planned collector migration, Rafael, an infrastructure developer at an online school, wants to pause the Claude API's trace export and label the pause "maintenance" so that teammates understand it. He is looking for the request field where that label goes.

The state he sends has no such field. The export target is a telemetry destination, an OpenTelemetry destination registered for the organization. The state that a caller sends is described by `TelemetryDestinationStateParams`, which has an enabled form and a disabled form and sets the state by `type` alone. A caller can't set the `reason` of a disabled state, because only the API sets it.

Rafael can still pause deliveries with an update:

```
POST /v1/organizations/telemetry_destinations/{destination_id}
```

When he disables an enabled destination this way, the Claude API records the reason as `caller`, the value used when a caller disabled it.